Whether older Claude Managed Agents code needs rewriting for per-tool overrides depends on its language. Python, TypeScript and Ruby dicts and hashes limited to `name`, `enabled` and `permission_policy` stay as they are. Go, Java, C# and PHP code that relied on one config type for all tools has to construct each `configs` entry from a tool-specific type instead. The cause is an eight-member union, discriminated by `type`, with a member for each built-in tool; `BetaManagedAgentsWebFetchToolConfigParams` is the one for `web_fetch`. In PHP:

```php
BetaManagedAgentsWebFetchToolConfigParams::with(enabled: false)
```